**The downloads capability for artifacts**

The downloads capability, which claude.ai gives artifacts, lets a page published from Claude Code offer viewers a file the page generates. Examples include a CSV export of a table and a PNG of a chart. Viewers save the file through a button or other control that uses the capability. Name the control and the file format in your prompt, and Claude declares the capability as part of publishing:

```text
Add a button that downloads this table as a CSV file.
```

Artifacts are available on Pro, Max, Ultra, Team, and Enterprise plans.